**Change plan: switching a Claude API workspace's default to US inference**

*Aim.* Messages API calls that omit `inference_geo`, the parameter for where the model runs, should use US infrastructure, while the workspace's allowed geos stay as they are.

*Step 1: check models.* Data residency lists support for `claude-opus-4-6`, `claude-opus-4-7`, `claude-opus-4-8`, `claude-opus-5`, `claude-opus-5-5`, `claude-opus-5-6`, `claude-sonnet-4-6`, `claude-sonnet-5`, `claude-sonnet-5-5`, `claude-sonnet-5-6`, `claude-haiku-5-5`, `claude-fable-5`, `claude-fable-5-1`, `claude-fable-5-2`, `claude-mythos-preview`, `claude-mythos-5`, `claude-mythos-5-1` and `claude-mythos-5-2`.

*Step 2: change the default.* `"us"` must already be in `allowed_inference_geos`. An Admin API Update Workspace request takes these settings inside `data_residency`, as Create Workspace does, and a field omitted from an update keeps its value. One field is enough:

```json
{
  "data_residency": {
    "default_inference_geo": "us"
  }
}
```

The Claude Console offers the same edit at `platform.claude.com/data-controls/residency`, or in the **Data residency** section when the **Data controls** page appears. Select the workspace in the dropdown next to the heading, change **Default** under **Inference geo** (the **Allowed** menu is there too), and click **Save**, then **Confirm**. If the menus are disabled or missing, the role may lack permission, so ask an organization admin.

*Step 3: verify with the Python SDK.* The `usage` object reports where inference ran, alongside `input_tokens` and `output_tokens`.

```python
client = anthropic.Anthropic()

response = client.messages.create(
    model="claude-opus-5-6",
    max_tokens=1024,
    inference_geo="us",
    messages=[{"role": "user", "content": "Define idempotency."}],
)
print(response.usage.inference_geo)
```

Run it as written to test an explicit US request, then remove the `inference_geo` line to test the new default.